Anthropic's article "How to scale agentic coding across your engineering organization" contrasts two kinds of rollout and says the difference between them often comes down to execution. Teams that deploy agentic coding thoughtfully see meaningful improvements in development velocity and engineer satisfaction. Teams that rush deployment without proper planning run into three problems, according to the article: resistance, inconsistent results and difficulty demonstrating value.